**Q: What kinds of company information does the cowork-plugin-customizer skill go searching for, and how are the searches organized?**

The skill's `search-strategies.md` reference, in Anthropic's knowledge-work-plugins repository, splits its query patterns into two groups.

"Finding Tool Names" covers the products an organization uses. It has six categories: source control, project management, chat, analytics, design and CRM.

"Finding Organization Values" covers details specific to the organization. It has three categories: workspace/project IDs, team conventions, and channel/team names.

Each category pairs searches with clues to look for. For example, the CRM category suggests searching "Salesforce" OR "HubSpot" and looking for deal mentions and customer record links.